When spending on Claude Sonnet 5.6 or Claude Opus 5.5 is higher than wanted, switching thinking off is not an available move, since adaptive thinking is always on for both. What a developer can change is how much the model reasons, and the cost of each request moves along with it. Higher levels spend more tokens for more capability, and lower ones give up some capability for faster, cheaper responses. That dial is the effort parameter, set in the Messages API like this:

```json
{"output_config": {"effort": "low"}}
```